`EnvironmentWorker` from the Python, TypeScript or Go SDK has to serve any self-hosted Claude Managed Agents session that attaches memory stores, either directly or through its single-item method (`handle_item()` in Python, `handleItem()` in TypeScript, `HandleItem()` in Go). Other workers do not mount stores: that rules out the `ant` CLI worker along with the C#, Java, PHP, Ruby and Rust SDKs. Platform matters too, since the feature is unavailable on Claude Platform on AWS and on Claude Models on Google Cloud (Anthropic managed).